First day on the project: a contractor at a nonprofit has been handed a key and wants a single terminal command proving it can see conversations that staff have started with Claude on their computers since July 1.

The Compliance API's local session list does this for Claude Enterprise organizations. The key must be a Compliance Access Key holding `read:compliance_user_data`; an Admin API key (`sk-ant-admin01-...`) receives 403 Forbidden.

```bash
curl --fail-with-body -sS -G \
  "https://api.anthropic.com/v1/compliance/apps/sessions/local" \
  -H "x-api-key: $ANTHROPIC_COMPLIANCE_ACCESS_KEY" \
  -H "anthropic-version: 2026-10-21" \
  --data-urlencode "created_at.gte=2026-07-01T00:00:00Z" \
  --data-urlencode "limit=100"
```

The key travels in the `x-api-key` header, alongside `anthropic-version: 2026-10-21`. The `created_at.gte` value sets the earliest creation time, with `Z` serving as the required UTC offset, and `limit=100` caps this response at 100 sessions. What comes back is metadata, without transcripts.